**Q: I'm new to the Claude Code Migration Kit. What does an implementer agent do in the translation step, especially when the rules don't cover a case?**

A: According to the kit's kickoff prompt, `prompts/04-translation-kickoff.md`, every agent in Step 3 reads the rulebook, `RULEBOOK.md`, and each implementer translates its one file. When the implementer meets something that the rulebook doesn't decide, it marks the spot with a greppable marker such as `TODO(port)`. That marker is a placeholder in the prompt, written `[TODO(port)]`, standing for your own TODO/PERF/BUG markers per rulebook §3. The implementer also puts a status trailer at the bottom of the translated file.